**Customer key or Anthropic-managed key: which combinations are allowed for Sealed Safety Data?**

Either kind of key works with both arrangements that store Sealed Safety Data (prompts, responses, and model reasoning, encrypted in Anthropic's format).

- With **Enterprise Frontier Safeguards (EFS)**, the beta Zero Data Retention option that writes to your own bucket, you can use your key or an Anthropic-managed key. Your key is the recommended choice.
- With **Anthropic managed**, the default, you can use an Anthropic-managed key or your key. There, the key falls under Enterprise Data Controls.

Bringing your own key does not put a workspace on EFS. A workspace on Anthropic-managed storage is outside EFS whichever key it uses, since EFS requires a bucket you own.